A release script for a board-game rules assistant pauses so that a human can open a browser and confirm the state of the team's Amazon S3 bucket. The developer, who works in Python, wants the script to print that state itself.

The Admin API returns it. The bucket is customer-owned storage for Enterprise Frontier Safeguards (EFS), which is in beta, and the Anthropic Python SDK retrieves one bucket by its ID. The request uses the same credentials as the Admin API requests for setting up customer-owned storage.

```python
client = anthropic.Anthropic()

storage = client.beta.organization.external_storage.retrieve(
    "estrg_01SDCCSbTxrXDpWc1phhtcfK"
)

print(f"status: {storage.status.type}")
```

The developer substitutes his own bucket's ID. `status.type` reports where the bucket is in its lifecycle: `pending_configuration`, `available`, `active` or `draining`. Each value corresponds to a status shown in the Claude Console.